**Where the Claude apps gateway stores developers' emails and names**

The Claude apps gateway has no user directory, so it records the last-seen values from each user's own session JWT. The most recent email address, display name and identity provider groups for a developer are PII, and by default they age out 90 days after that developer was last active. The number of days is configurable through `admin.identity_retention_days`. All three values are kept in the `principal_emails` table.